**Q: What does an MCP Server actually do? Does it implement the service's features itself?**

An MCP Server, in Model Context Protocol (MCP) terms, is a specialized interface to some outside service. The underlying data and functionality are implemented by that service, and the MCP Server provides access to them. It exposes three kinds of things in a standardized way: tools, prompts and resources. A GitHub MCP Server is a good illustration. Repositories and pull requests are GitHub's features, and the MCP Server wraps that functionality and presents it as a standardized set of tools, so an application built on Claude can connect to it.